**We use fast mode in one workspace, and I'd love to stop that team from eating our whole allowance. Is there a separate knob for it?**

There is, provided the Rate Limits API list endpoints show fast mode limits for your organization. In that case a `model_group` entry accepts two extra limiter types on the Set Workspace Rate Limits endpoint of the Claude Admin API: `fast_itpmca`, which is cache-aware input tokens per minute, and `fast_otpm`, which is output tokens per minute. With the Python SDK:

```python
client = anthropic.Anthropic()

entry = client.organization.workspaces.rate_limits.update(
    "rlt_01NwFawrTvAijwqn8AjKVBPS",
    workspace_id="wrkspc_01JwQvzr7rXLA5AGx3HKfFUJ",
    limits=[{"type": "fast_otpm", "value": 100000}],
)
```

Replace the IDs with your own, and list your limits first to confirm that the fast mode types appear. This endpoint isn't offered on Claude Platform on AWS.